**Q: I'm new to sales ops and saw that Attention grades calls against something called MEDDIC. What is that, and what's hard about having AI do it?**

MEDDIC is a sales qualification framework. The letters stand for Metrics, Economic Buyer, Decision Criteria, Decision Process, Identify Pain and Champion. Attention, whose AI sales platform uses Claude as its reasoning engine, evaluates sales calls against strict qualification frameworks, and MEDDIC is the example given in Anthropic's case study on the company.

There are two ways the evaluation can fail. The system might hallucinate, meaning it invents details that were not in the call, or it might produce advice too generic for anyone to act on. Attention's platform has to avoid both. The case study's view is that transcription is easy while reliable, nuanced sales intelligence is not.